`session_files/${session.id}` is a per-session folder pattern for files downloaded from Claude Managed Agents (beta) with the TypeScript SDK. Create it with `fs.mkdirSync` and `{ recursive: true }`, then store every listed file `f` inside it under `f.id`. Never derive the write path from `f.filename`, which is an untrusted value.

```typescript
import fs from "fs";

const outDir = `session_files/${session.id}`;
fs.mkdirSync(outDir, { recursive: true });

// f is a downloadable entry from client.beta.files.list
const resp = await client.beta.files.download(f.id);
fs.writeFileSync(`${outDir}/${f.id}`, Buffer.from(await resp.arrayBuffer()));
```